# How to control which hosts sandboxed commands reach in Claude Code

The Claude Code sandbox isolates Bash commands on macOS, Linux and WSL2, and its `sandbox.network` setting governs the hosts, ports and sockets those commands can reach. These steps go from a basic allowlist to a locked one.

1. **Pre-allow routine domains.** Add them to `sandbox.network.allowedDomains` so that sandboxed commands don't prompt for them. Any settings file works: user (`~/.claude/settings.json`), project (`.claude/settings.json`), local (`.claude/settings.local.json`) or the managed settings your organization deploys.
2. **Subtract exceptions.** List unwanted domains in `sandbox.network.deniedDomains`, also valid in any file. The block holds even when the domain falls inside a wildcard you allowed.
3. **Replace prompts with refusals.** With `sandbox.network.strictAllowlist`, a host outside the allowlist is denied instead of producing a prompt. This key belongs in user or managed settings only.
4. **Hand the list to the organization.** An administrator can use `sandbox.network.allowManagedDomainsOnly` to lock the network allowlist to managed settings. No other file can hold this key.
5. **Use your own proxy if you have one.** `sandbox.network.httpProxyPort` routes the sandbox's HTTP traffic through it, and `sandbox.network.socksProxyPort` does the same for SOCKS traffic. Both are allowed in any settings file.
6. **Decide whether the proxy should read HTTPS.** `sandbox.network.tlsTerminate` has the sandbox proxy terminate TLS so that it can read HTTPS requests. Like `strictAllowlist`, it is limited to user or managed settings.

Steps 1, 2 and 5 can therefore be shared in a project's `.claude/settings.json`, while steps 3, 4 and 6 cannot.